**Why editing a copied message also changes the original in Go v2**

Go code for the Claude API that copies a request message and then replaces the copy's content behaves differently after the move from SDK v1 to v2, which uses API version `2026-10-21`. Under v1, assigning to `duplicate.Content` left the original alone. Under v2, the equivalent assignment to `duplicate.OfUser.Content` shows up in both values. The cause is that `MessageParam` now holds a pointer, here a `*UserMessageParam`, and both values refer to one message.